**Reading the Plaid Developer Tools tool names against the plugin's description**

Four tools are named on the Claude marketplace page for Plaid Developer Tools, a plugin on claude.com that is offered for monitoring, debugging and optimizing a Plaid integration. The same page says that developers can use the plugin to build agents with the Anthropic API, and that those agents fetch three things: Plaid Link conversion insights, usage metrics and Item diagnostics. Setting the tool names beside that description shows where the wording overlaps.

| Tool name | Verb in the name | Object in the name | Related wording in the description |
|---|---|---|---|
| `plaid_debug_item` | debug | item | "Item diagnostics" |
| `plaid_get_link_analytics` | get | link analytics | "Plaid Link conversion insights" |
| `plaid_get_usages` | get | usages | "usage metrics" |
| `plaid_list_teams` | list | teams | none |

Three of the four names share a word with one of the kinds of data that the description mentions: item, link and usage. The remaining tool, `plaid_list_teams`, refers to teams, which the description does not mention. This pairing rests only on the shared words, since the listing does not itself assign a tool to each kind of data.

All four identifiers follow one pattern, which is the prefix `plaid_`, then a verb, then an object, joined by underscores in lowercase. Two of them use `get`, one uses `list`, and one uses `debug`, a verb that also appears in the plugin's tagline, "Monitor, debug, and optimize your Plaid integration".